Dmitri runs operations for a small logistics firm, and his team's agent on Amazon Bedrock pulls tools from an outside server. One of those tools needs different settings from the rest, and he wants to know how to single it out in Terraform.

The Anthropic Terraform provider, which is in public beta, handles this in the `anthropic_beta_bedrock_agent` resource, a Managed Agents agent on Amazon Bedrock. Its `tools.mcp_toolset` block has a `configs` list of per-tool overrides. Every entry in that list requires `name`, a string of 1-128 characters that names the MCP tool to configure. The name tells the override which tool it applies to, and it is the only required attribute of the entry.

```terraform
tools = [{
  mcp_toolset = {
    mcp_server_name = "shipping"
    configs         = [{ name = "cancel_shipment", enabled = false }]
  }
}]
```

The server and tool names here are examples.